A furniture-rental startup runs staging with plain Helm commands and production with Argo CD. Both Claude Enterprise MCP tunnel installs stored a bad address, and the developer wants one recipe that makes the installer run again.

Two recipes are needed when the setup component issues the server certificate. Without Argo CD, put `--set setup.force=true` after `-f values.yaml` in the `helm upgrade` command:

```bash
  -f values.yaml --set setup.force=true
```

With Argo CD, start a full sync with no `setup.force`. Before editing any value there, turn off automated sync, record `setup.skip`, and set it to `false`.

Either action comes immediately after removing the stored domain, because new pods can't start until setup passes. A research preview tunnel needs release 3.0.0 or later for this correction.